Screenshot pruning is the removal of older screenshots from the history of a Claude computer use loop, and it is the recommended approach on models without preserved thinking. Several screenshots should be removed at once, since dropping one on every turn invalidates the prompt cache on every turn. As a reasonable default, an application prunes every 25 turns and keeps the last three screenshots.